# Design Note: Approving Claude Code Tool Calls with a Console Hook

**Goal.** An admin wants Claude Code to stop prompting developers for routine Bash commands. The proposal is a hook, delivered through the JSON on the Enterprise Admin Console's **Claude Code** page, that answers `allow` for those commands. Console hooks need Claude Code 2.1.336 or later.

**What approval does.** When the hook approves a tool call, Claude Code runs it without asking the developer. Deny and ask rules are the exception: if one matches the call, the hook's approval doesn't skip it.

**Where the command runs.** A Bash command approved by the hook runs outside the sandbox if nothing turns the sandbox on. The design therefore has to pick one of two ways to turn it on:

* List hosts in **Allowed egress hosts**, with no `*` entry.
* Turn it on in the computer's managed settings.

Adding `sandbox.enabled` to the console's JSON isn't a third way, because that key doesn't turn the sandbox on from there.

**Remaining gaps.** With either method, the approved command still runs outside the sandbox in three situations: on native Windows, on a computer where the sandbox can't start, and when the developer has excluded that command from the sandbox.

**The developer's own hook settings.** A developer can't switch off the approving hook with a personal `disableAllHooks` setting, since that setting doesn't stop console hooks. Hooks that the developer wrote continue to run next to the console's hook. If only managed hooks should run, the admin sets `allowManagedHooksOnly`.